**RFC 8414 metadata for a device-code bootstrap server**

The RFC 8414 metadata document tells Claude Desktop where a bootstrap server's authorization endpoints are when that server runs in device-code mode. It is served under the `bootstrapUrl` path; a trailing `/bootstrap` or `/user/bootstrap` is stripped to form the issuer base.

```text
GET https://YOUR_BOOTSTRAP_HOST/.well-known/oauth-authorization-server
```

```json
{
  "issuer": "https://YOUR_BOOTSTRAP_HOST",
  "token_endpoint": "https://YOUR_BOOTSTRAP_HOST/oauth/token",
  "device_authorization_endpoint": "https://YOUR_BOOTSTRAP_HOST/oauth/device"
}
```

Each endpoint URL has to share the `bootstrapUrl` origin, and the app rejects metadata that points elsewhere.